**PHP array messages after the move to Claude API version 2026-10-21**

If a PHP application passes its conversation to Claude as arrays, those arrays need no edits when you upgrade to the SDK for API version `2026-10-21`. Do not remove `'role'` from them. The new per-role classes set the role themselves, but an array has no class to imply one, so the key has to stay.

```php
['role' => 'assistant', 'content' => 'How can I help?']
```

Code that works with message objects imports them from `Anthropic\Messages`, or from `Anthropic\Beta\Messages` for the beta classes.